`environments.NewWorkPoller` takes a context, a client and an `environments.WorkPollerOptions` value, and builds the Go SDK's poller for a self-hosted Claude Managed Agents work queue. Setting `AutoStop: param.NewOpt(false)` turns off the automatic stop signal, which suits containers that make the stop call themselves.

```go
poller := environments.NewWorkPoller(ctx, client, environments.WorkPollerOptions{
    EnvironmentID:  environmentID,
    EnvironmentKey: environmentKey,
    AutoStop:       param.NewOpt(false),
})
```

Work items are then consumed through three methods: `poller.Next()`, `poller.Current()` and `poller.Err()`.